**Q: I want an encryption key out of my Terraform config, but it's attached to a workspace. Can I detach it and then destroy it?**

No. Attaching the key to a workspace is one-way, so there's no detach step. The Anthropic Terraform provider deletes an `anthropic_external_key` configuration on `terraform destroy` only while no workspace uses the key, and archived workspaces count as users too. Archiving the workspace won't free it.

What you can do is stop managing the key. Use a Terraform `removed` block with `lifecycle { destroy = false }` for the resource. Terraform then lets go of the key without trying to delete its configuration.